**A label added, but no Claude Code session on a public repo**

Suppose a maintainer with write access labels a pull request in a public repository, yet the PR's author lacks write access: no session starts. The reverse case, an author with access and an event caused by someone without it, is skipped too. Both parties need write access for a pull request event to fire the GitHub trigger of a Claude Code cloud scheduled task, the research preview feature previously named routines. **History** stays silent about such skips.